Viewers of a remote chess tournament complain about choppy sound and blurry boards, so Erik plans a call-quality dashboard and needs to know which numbers exist. The Zoom Video SDK for Linux defines four statistics structs, documented in the Linux API reference of the partner-built Zoom plugin's video-sdk skill. `ZoomVideoSDKSessionAudioStatisticInfo` holds `frequency`, `latency`, `Jitter`, `packetLossAvg` and `packetLossMax`. `ZoomVideoSDKSessionASVStatisticInfo` carries `frame_width`, `frame_height` and `fps`, plus the same `latency`, `Jitter`, `packetLossAvg` and `packetLossMax`. `Jitter` is capitalized in both, and the two packet loss fields are floats. `ZoomVideoSDKVideoStatisticInfo` and `ZoomVideoSDKShareStatisticInfo` each contain `width`, `height`, `fps` and `bps`.

```cpp
void read(const ZoomVideoSDKSessionAudioStatisticInfo& audio,
          const ZoomVideoSDKVideoStatisticInfo& video) {
    int jitter = audio.Jitter;
    float loss = audio.packetLossAvg;
    int fps = video.fps;
}
```